A 400 error after switching a request to Claude Fable 5.1 or Claude Mythos 5.1 can come from how tool selection is configured. Anthropic's recommended replacements are strict tool use or structured outputs. The settings that trigger the error on these two models are the `tool_choice` types `any` and `tool`, and either one is enough to cause it.